A house cleaning company has loyal clients but only a handful of ratings online. The owner, Alicia, means to ask happy customers for feedback after each visit. By the time she remembers, days have passed.

The `google-reviews` component of Zapier for Home Services, a plugin in the Claude marketplace, ties the request to the end of the work. Through Zapier, it sends customers a review link when a job is marked complete. Its stated purpose is to get more Google reviews.

The trigger depends on where the job is tracked. The component names three systems: Jobber, Housecall Pro or ServiceTitan. Alicia's teams use Housecall Pro, so marking a cleaning job complete there is the event that sends the link to that customer. She no longer needs to remember to ask, but the job does have to be marked complete for the link to go out.